Marisol, a dental hygienist on Claude's Pro plan, checks her budget in Claude every Sunday. This week her credit union's entry reads "Sign-in expired." She is using Personal Finance, the beta for Pro, Max, and Ultra plans in the US that reads linked bank accounts through Plaid, a network connecting apps to banks. Banks sometimes end Claude's access, and the bank then shows "Sign-in expired" or "Claude's access to this bank has ended."

To fix it, she goes to Personal Finance and opens her linked accounts: the three-dot menu, then "Manage linked accounts," on the web and Claude Desktop, or the gear icon on iOS and Android. She selects "Sign in again" on the bank and enters the same bank login she first linked it with. Success shows "Claude can read [bank] again," and her dashboard stays as it was.